**I'm a product manager, not a researcher. A colleague showed me the grant tradeoff chart Claude built for her. Is that only for funding decisions?**

Not at all. Asking Claude in Claude.ai chat for a tradeoff chart works on any decision where you're holding several variables and no single column sorts the options cleanly. Roadmap priority is one such case, and staffing is another.

The method matches your colleague's: describe the decision and name the tension outright, as "long shots for big money versus safer bets" does for grants. Stating the tension directly is what produces a chart that places the tradeoff in space and shows every dimension at once.